A code of 0 seen while debugging a Zoom meeting join is not necessarily a failure, since that number often signals that the call worked. The way to be sure is to look the value up among the enum values of the Zoom Meeting SDK. One such value, cited in a note under the join-failure table of the Meeting SDK troubleshooting guide in the partner-built Zoom plugin for Claude, is `SDKERR_SUCCESS = 0`.